`bannerBehavior`, a setting under `claudeAiImport`, controls the import prompt in Claude Desktop on 3P, the desktop app that sends inference through a third-party provider. The import prompt asks users to import their history when they start a new chat or task, which spares them from finding the import setting themselves. It's an optional tool for a move from Claude Enterprise. Admins set it to `off`, `detect`, or `show`, and `off` is the default.